**I want this agent cheap, so I just left `workflows` out of my `multiagent_20261001` block. That means they're off, yes?**

They're on. In Claude Managed Agents (beta), dynamic workflows default to enabled on the `multiagent_20261001` type, so omitting the member leaves the agent able to start workflow runs, the background jobs in which many agents work in phases. Each of those agents uses tokens. To keep workflows off, disable them explicitly, as in this Python block:

```python
multiagent={
    "type": "multiagent_20261001",
    "subagents": {"type": "enabled", "predefined_agents": [reviewer.id]},
    "workflows": {"type": "disabled"},
}
```

Disabling workflows doesn't remove the roster: this agent can still delegate to the reviewer. If you want them later, change the member to `{"type": "enabled"}`, add a `system` prompt line saying when to start a run, and give sessions a budget.